**Some of our Claude Fable 5.1 jobs are hard refactors and others are routine cleanup. Should they share one effort setting?**

They don't have to. Claude Fable 5.1 supports all five levels of `output_config.effort`: `low`, `medium`, `high`, `xhigh`, and `max`. Begin at `high`, which is the default.

For the most capability-sensitive agentic and coding work, such as the hard refactors, step up to `xhigh` or `max`. For routine or latency-sensitive work, step down to `medium` or `low`, but only once your evals show that quality holds.

Whenever you run at `high` or above, set a large `max_tokens`. It is a hard limit on total output, meaning thinking plus response text together.